**Q: We built a QuickDesign workflow on `kling-2.1-pro` a while back. I take it the 2.x Kling models were dropped when Kling 3 arrived?**

No, the QuickDesign skill for `@quickdesign/cli` lists them as retained. It names three older versions, `kling-2.6-pro`, `kling-2.1-pro` and `kling-2.1-standard`, and says they are kept for users with prior workflows, which describes your case. For new work, the skill says to default to the `kling-3-*` models, such as `kling-3-pro` and the cheaper `kling-3-standard`. To compare the Kling models, it gives this command, which lists costs for the video category and keeps only the lines that mention Kling:

```bash
quickdesign cost --category video | grep kling
```